The `cold-start-interview` skill of Anthropic's Commercial Counsel plugin (`commercial-legal`, in anthropics/claude-for-legal) builds the sales-side playbook first when a user wants both sides, since it is usually the smaller surface, being mostly the company's own paper. The user then runs:

```
/commercial-legal:cold-start-interview --side purchasing
```

`**Active side:** both` is recorded only after both playbooks are populated; after the first pass the line reads `**Active side:** sales`, with a note that purchasing is still pending. The skill says the review skills will ask which side a contract is on if whose paper it is doesn't make that obvious.